Anthropic's internal agentic-coding benchmark states its costs per attempt, at list prices, following the way a customer's organization is metered on the Claude Platform. In every request of the agent loop, the prior prompt is priced as a prompt cache read, and the new tokens are priced as a 5-minute cache write. An advisor call, meaning a consultation with a second model that advises the working model, uses no cache, so it is priced from the tokens recorded for it.